# Choosing between `/compact`, `/clear` and a new `query()` in the Claude Agent SDK

A conversation in the Claude Agent SDK accumulates history with each turn. Three tools deal with that history, and the choice depends on whether later prompts still need it. You run either command by starting a prompt string with its name.

| Situation | Use | Effect |
|---|---|---|
| The work continues, but the history has grown large | `/compact` | Older messages become a summary and important context survives |
| Streaming input mode, and the next prompt is unrelated | `/clear` | Context is emptied for the prompts that follow |
| One-shot calls, and the next task is unrelated | A fresh `query()` | The call begins empty on its own |

**Pick `/compact` to keep the thread.** It reduces the size of the history and does not discard it outright. It needs enough earlier messages to summarize, so it belongs in a session that has prior turns, such as a resumed session or one in streaming input mode. A brand-new one-shot `query()` has empty context and gives it nothing to work on.

**Pick `/clear` to start over on a live connection.** Streaming input mode sends multiple prompts over a single connection, and `/clear` is useful there. After it runs, subsequent prompts see none of the earlier conversation. The old conversation is not deleted. It stays on disk, and passing its session ID to the `resume` option brings you back to it.

**Skip both for independent one-shot tasks.** Starting another `query()` already gives you a clean slate, so it replaces `/clear` in that pattern.